**Empty the tools array or set `tool_choice`? I want a replay with zero tool calls.**

Set `tool_choice` to `none`. On Claude models with preserved thinking (Claude Haiku 5.5, for example), a `thinking` block's signature records the `system` prompt, the set of `tools` and the earlier messages, and the Claude API requires those to match when the block is replayed. `tool_choice` lies outside that comparison, so changing it blocks tool calls without disturbing the result.

Deleting even one tool from the capture does disturb it: every request becomes a `tool_set_changed` break that your replay created, not your application. The `drop_block_probe.py` script already applies the `none` setting to each request that declares tools.